Material for a company-wide newsletter can come from five places, provided Claude has access to them. Four are Slack, email, the calendar and documents, and the fifth is external press, meaning mentions of articles or coverage the company received during the past week. The list is given in company-newsletter.md, the newsletter guide within the internal-comms skill of Anthropic's anthropics/skills repository on GitHub.